Notes from Monday's chat keep turning up in Tuesday's, but only in one host application; in another, the notes vanish sooner than expected. The hobbyist who built this scratchpad tool keeps the notes in a variable for as long as the program runs, and she also hopes to host it on the web later.

Her scratchpad is a stdio Model Context Protocol (MCP) server, and SEP-2567 (created 2026-03-11, Final status) explains both troubles. Process lifetime has an undefined scope: the host decides whether one process means one conversation, one application launch, or something else. A server that depends on it also cannot offer equivalent behavior over HTTP, where there is no process per client.

The SEP therefore says stdio servers SHOULD migrate to explicit state handles. She adds a `create_*` tool that returns an identifier, stores notes under that identifier, and takes it as a parameter in the other tools.